**The Helm setup when the MCP tunnel already exists**

The Helm setup for Claude Enterprise MCP tunnels is also the procedure for adding a cluster to a tunnel that is already running. Follow it from start to end, working from a new directory; its steps are marked where another install of an existing tunnel differs. Two things precede it. Meet the Helm prerequisites, which include an IP allowlist entry and outbound connections for the new cluster. Then choose `gateway.replicaCount` for each cluster and use the chosen count during setup.